After the last workspace leaves a customer-owned Amazon S3 bucket in the Enterprise Frontier Safeguards (EFS) beta, five things have to remain: the bucket, IAM roles, KMS key, lifecycle rules, and versioning. Waiting won't clear this state. Only two actions do: choosing the bucket for a workspace once more, or deleting the storage destination. The Claude Console labels the state **Draining**.